Reviewing a supplier agreement, a purchasing officer named Ingrid does not want any marks placed on the document until she has heard what they will be.

The default workflow of `/pdf-viewer:annotate`, from the PDF Viewer plugin in Anthropic's anthropics/knowledge-work-plugins repository, is arranged that way. In the Propose step, Claude is told to describe to the user what it plans to annotate. The command's own example reads: "I'll highlight the termination clause on page 2, add a note 'Review 30-day window' next to it, and stamp page 1 as DRAFT. Sound good?"

The Apply step follows on the user's approval. Claude then calls the `interact` tool with batched commands: `add_annotations`, which places the markup, plus `get_screenshot` of the affected page. Once Ingrid says yes, she gets both the annotations and a picture of the page that carries them.